The `headers` argument of `client.beta.webhooks.unwrap()` (Python SDK, beta) takes the HTTP headers of a Claude Managed Agents webhook exactly as they arrived. Every delivery includes `webhook-id`, `webhook-timestamp` and `webhook-signature`, and these must be passed through untouched. Do not look for a single `X-Webhook-Signature` header, since that is not the wire format. In Flask:

```python
event = client.beta.webhooks.unwrap(
    request.get_data(as_text=True),
    headers=dict(request.headers),
)
```